**A single Claude Console organization for research credits**

A single Claude Console organization holds the free API credits that Anthropic's External Researcher Access Program allocates to an approved research program with multiple researchers. With this setup the research program can add or remove collaborators as needed, monitor usage across the team, and ensure compliance with Anthropic's policies. If its needs change significantly over time, it should submit an updated application to discuss potential adjustments to the allocation.